**When `y` and `n` still answer dialogs after updating Claude Code**

If `y` confirms and `n` declines dialogs on Claude Code v2.1.280 or later, check how old `~/.claude/keybindings.json` is. Running `/keybindings` before v2.1.280 created a file containing those two letter bindings, which were defaults at the time, and the entries keep working for as long as they are in the file. To turn them off, delete these lines, which bind the letters to `confirm:yes` and `confirm:no`:

```json
"y": "confirm:yes",
"n": "confirm:no"
```